To find out which RBAC (role-based access control) Groups carry Claude Code managed settings, and in what order of precedence, a caller of the beta Claude API sends a GET request to `/v1/organizations/claude_code/managed_settings/rbac_groups`. Groups are listed highest precedence first. This operation is named List RBAC Group Claude Code Managed Settings.